**Two improvements in Claude Code 2.1.310: large transcripts and blocked reads**

Very large transcript files are handled with improved memory use while a non-interactive session, meaning one run with `-p` or the Agent SDK, goes through compaction. Separately, blocking reads outside the working directories can cause shell commands to ask for permission, and users are now told when that is so. The notice sits in the prompt that auto mode shows ahead of the first such read. Claude Code shipped both in 2.1.310.